**I like to open with wins, tuck the risk near the end, and say "there might be some delays" until I know more. Surely that's the tactful approach, even by the standards of Anthropic's product-management plugin?**

Its stakeholder-update skill counts that approach among its four common mistakes in risk communication. The first is burying risks in good news, when important risks should lead. The second is vagueness, and "There might be some delays" is the skill's own example; it wants what, how long and why. The third is presenting a risk without a mitigation, since every risk should come with a plan. The fourth is waiting too long: "A risk communicated early is a planning input. A risk communicated late is a fire drill."